A `404` comes back each time an on-call engineer at an email-security gateway tries to create a Verification Portal link for a customer. She is about to conclude that her company lacks access to the feature.

On the Claude API, `POST /v1/user_profiles/{id}/action_urls` creates an enrollment link for a user profile, the record that identifies an end customer. It returns a `404` in two different cases: when creating enrollment links isn't enabled for the calling organization, and when it can't find the user profile ID in the path. Because the status is the same, it doesn't tell her which case she has hit. The ID is the thing to check first, for instance for a typo or a profile that was never created. If the ID is right, enrollment links may not be enabled for her organization.